**Q: With `BetaCompactionConfig` in the Claude beta Messages API, where do I set the token threshold that fires compaction, and the flag that pauses afterward?**

Neither setting exists on this object. `BetaCompactionConfig` has no trigger and no pause flag. Sending the parameter is itself what causes compaction: a request that includes it compacts the whole conversation. The response is the signed `compaction` block alone, and nothing is sampled after that block, so the same request does not go on to produce a further reply. The timing is decided by which request you attach the parameter to. To continue, send a later request with the `compaction` block first in `messages`, replacing the messages it summarizes.